Consider a support assistant that sends Claude the same lengthy product manual with every question. The wait comes from reading that manual again, and the first Claude API lever for it is prompt caching, with the unchanging text ordered ahead of everything else. Dynamic content above the breakpoint causes a cold read. Once the cache is in place, input the task never uses can be cut or deferred. With only a short prompt, the bill may fall a lot while the timing shows no visible change.